Session events under async tools (beta, select models) in Claude Managed Agents reveal nothing about scripts, the short programs that the agent writes to call its tools and that Anthropic's servers run. There is no event that shows a script, and none that shows a script's output. A tool call that runs does appear, through the same event types that a session without async tools emits.